**`CLAUDE_CODE_FORCE_TERMINAL_IMAGES`**

`CLAUDE_CODE_FORCE_TERMINAL_IMAGES=1` makes Claude Code draw the `Image` elements of a mod as pictures. Use it when your terminal draws kitty graphics protocol images with Unicode placeholders and you still see an `Image`'s dimmed `alt` text. The variable is not suited to every environment, and there are places where it should not be set.

```bash
export CLAUDE_CODE_FORCE_TERMINAL_IMAGES=1
claude
```